**Q: I assumed Notion would build a separate console for managing AI agents, apart from the boards and docs that people use. Is that the direction?**

No, Notion describes the opposite goal. In Anthropic's case study of the company, Notion is building toward a workspace in which the tools that already organize collaboration between people also act as the interface for working with agents. The examples given are task boards, suggested edits and version history. This is stated as a direction Notion is working toward, though the task board already plays that role: in Notion's agent orchestration, built on Claude Managed Agents (Anthropic's APIs for building and deploying cloud-hosted agents), a team creates a task, moves it to "ready to start," and Notion invokes a Claude session.